A spreadsheet copilot on the Claude API already appends system-role messages mid-chat to `claude-opus-5-6`. Now its developer wants to enable and disable a chart-drawing tool between turns, and assumes nothing extra has to be switched on.

An opt-in is required. Mid-conversation tool changes are in beta, on the same models as mid-conversation system messages, and a request turns them on with one of two beta headers: `inline-tools-2026-09-15` or `mid-conversation-tool-changes-2026-07-01`. When a platform accepts both, `inline-tools-2026-09-15` is the one to send. The Claude API accepts both, so the copilot uses it.

In the Python SDK, the call goes through `client.beta.messages.create` with this argument:

```python
betas=["inline-tools-2026-09-15"]
```

With the header set, `tool_addition` and `tool_removal` blocks in a `role: "system"` message offer or withdraw tools while the `tools` array and the cached prefix stay unchanged.